Halfway through a stock-taking run, a craft brewery's developer realizes that the job has a misleading name, lacks a batch label, needs a different tool list and has too low a spending limit. Starting over would waste the work done.

A Claude Managed Agents session accepts updates for most of this. An update can override:

- `title`, the human-readable name
- `metadata`, the user-provided key-value pairs (at most 8 keys)
- `agent.tools` and `agent.mcp_servers`, which are local to that session

The limit is the session's `budget`, the spend cap present when one was set at creation. An update can only change it or remove it. Its amount is in cents, so "500" is $5. One field is off limits: `vault_ids`, the MCP credential references, is create-only, and updates that set it are rejected.